"Use account memory" is a setting found under Memory on the page of a classic project in Claude Cowork. A Cowork project shares memory, the context Claude remembers from earlier work, with the user's chats outside of projects. Turning "Use account memory" off keeps that project's memory separate from those chats.